**`client.messages.create` through `write_to_file`: a complete spreadsheet script**

`client.messages.create` starts the Python workflow for making an Excel file with Agent Skills on the Claude API, given the `xlsx` Skill and the `code_execution_20250825` tool. The script then extracts each `file_id`, fetches metadata and content from the Files API, and saves under the reported filename.

```python
response = client.messages.create(
    model="claude-opus-5-6",
    max_tokens=4096,
    container={"skills": [{"type": "anthropic", "skill_id": "xlsx", "version": "latest"}]},
    messages=[{"role": "user", "content": "Create an Excel file with a simple budget spreadsheet"}],
    tools=[{"type": "code_execution_20250825", "name": "code_execution"}],
)
for item in response.content:
    if item.type == "bash_code_execution_tool_result" and item.content.type == "bash_code_execution_result":
        for file in item.content.content:
            file_id = file.file_id
            file_metadata = client.files.retrieve_metadata(file_id=file_id)
            file_content = client.files.download(file_id=file_id)
            file_content.write_to_file(file_metadata.filename)
```